**Giving a substitute model its own thinking configuration**

When a request to Claude's beta Messages API is declined for policy reasons and retried server-side on a substitute model, that retry may need different thinking settings from the original request. The attempt can be set to `adaptive`, `between_tools`, `disabled` or `enabled`, which are the types the main request also offers, or the value can be `null`. The place for this is the `thinking` field inside an entry of the `fallbacks` array, and the `server-side-fallback-2026-07-01` value of the `anthropic-beta` header brings its rules into effect. Fallbacks are not supported on every model.

```json
"fallbacks": [
  {"model": "<fallback-model>", "thinking": {"type": "disabled"}}
]
```